**A hook that reports success with nothing in it**

A build engineer uses Claude Code interactively on Bedrock, with a `PostToolUse` hook that reads the output of long builds. Occasionally the hook receives a success with no output while the build is still running.

Claude Code 2.1.352 (December 17, 2026) explains it. Commands over a minute old were changed to move to the background when a subagent has a message, on Bedrock, Vertex and Foundry, or with telemetry off. The change did not apply in `claude -p` or on self-hosted runners. For a command moved this way, `PostToolUse` hooks see an empty success with no output.

One variable avoids this:

```
CLAUDE_CODE_DISABLE_BACKGROUND_TASKS=1
```

It turns off all background tasks, so he should set it only if he can do without them.